A developer is defining the storage schema for Claude for M365 traces arriving at his company's OpenTelemetry collector. He wants to know which fields hold what users wrote or opened, and why several listed attributes never show up in his data.

Two marks on the add-in's span attributes answer this. An attribute marked "content" carries user-generated data. Examples on the `agent.query` root span are `user.message`, the prompt, and `document.url`, the URL of the open Office document.

An attribute marked "managed settings document only" is sent only to a collector delivered by an administrator-managed settings document, such as the one Claude for Government delivers. Even then it is sent only when the administrator selected that attribute's category. His collector is set through a bootstrap endpoint on a Microsoft Foundry deployment, so attributes with that mark do not reach it, and his schema can leave them out.